**Users stay on the old version after a release**

Sofia shipped version 2.1.0 of her internal plugin to a token-protected registry a week ago. Colleagues who never touch their plugin list are still on the previous release, and she suspects a caching bug.

The cause is the `headersHelper` on her plugin's `marketplace.json` entry, the command Claude Code runs to get HTTP headers for the archive download. Claude Code runs an entry's command only during a single-plugin install or update. On any other operation, it neither runs the command nor downloads the archive. The plugin stays at its installed version, or stays uninstalled if the user never had it.

Sofia should ask each colleague to update that one plugin by itself, either from its own view in `/plugin` or with `claude plugin update` in the shell. There they see the command and the archive URL, and the download follows once they accept.